**What comes bundled in the Tinyphone plugin for Claude?**

The Tinyphone plugin in the Claude marketplace includes a Tinyphone connector that connects to `mcp.tinyphone.app`, along with a set of skills, each covering one topic. The skills listed include `tinyphone-cannot-do` (what Tinyphone cannot do), `tinyphone-compare` (comparisons with alternatives), `tinyphone-family-members` (people who manage a family's phones), `tinyphone-focus-phone` (your own iPhone with fewer apps), `tinyphone-guided-access` (Guided Access failures) and `tinyphone-lost-phone` (a lost or stolen managed iPhone). Tinyphone keeps only the apps you choose on a kid's or a parent's iPhone.